`$"{call.Name} failed: {ex.Message}"` is a suitable error text for a custom tool that threw in a C# client of Claude Managed Agents (beta). The agent reads it. The client builds it in a `catch` block and still sends a `BetaManagedAgentsUserCustomToolResultEventParams`, setting `CustomToolUseID` to the call's ID and `IsError` to true. `RunCustomTool` is your tool runner, and `Send` posts one event to the session.

```csharp
string text;
bool failed = false;
try { text = RunCustomTool(call.Name, call.Input); }
catch (Exception ex) { (text, failed) = ($"{call.Name} failed: {ex.Message}", true); }
await Send(new BetaManagedAgentsUserCustomToolResultEventParams
{
    CustomToolUseID = call.ID,
    Content = [new BetaManagedAgentsTextBlock { Text = string.IsNullOrEmpty(text) ? "(no output)" : text }],
    IsError = failed,
});
```